social-community-reply-drafts, an Agent Skill in the Claude marketplace plugin Social Posts Skills - Automations.app, works on comments that are supplied to it. It triages them and then drafts respectful, human-reviewed public replies or private follow-up suggestions. Its limits are stated in the listing: the skill does this without sending or moderating content.